**"Start narrow": migrating the workshop's tools**

"Start narrow" is the recommended approach for moving the mock tools of the Claude Agent SDK workshop (`anthropics/agent-sdk-workshop`) to real APIs. The mocks are Python functions that read static JSON. The approach has three steps: swap one tool for its real integration, verify that it works, and then expand to others. Rewriting all 19 tools at once is what the advice warns against.